A skill's instructions often point at a folder instead of a file: "pick the appropriate template from `templates/`" or "run the matching script in `scripts/`". An agent reading a skill served over the Model Context Protocol (MCP) has to see that folder's contents before it can act. Asking `resources/list` covers the server's whole resource space, and a server with a large, generated or unenumerable catalog may not implement useful global listing at all. SEP-2640, the Final Skills Extension proposal created 2026-04-23, answers this scoped question with an optional method, `resources/directory/read`.